A financial modeling assistant has gathered its background material online. For the calculation phase, the developer wants it to work only from what it already has. So far he has added "please don't browse" to each user message.

Claude Managed Agents can turn the web tools off in the configuration of an existing session. The built-in toolset entry, `agent_toolset_20260401`, has a `default_config` for toolset defaults and a `configs` list for individual tools. This Python SDK beta call sets the default permission policy to `auto` and disables web fetch and web search:

```python
client.beta.sessions.update(
    session.id,
    agent={"tools": [{
        "type": "agent_toolset_20260401",
        "default_config": {"permission_policy": {"type": "auto"}},
        "configs": [
            {"name": "web_fetch", "enabled": False},
            {"name": "web_search", "enabled": False},
        ],
    }]},
)
```

The session must be `idle` when the call is made. Since the `tools` array is replaced in full, other tools that the assistant still needs go in the same list.